A plant with nothing but an export folder can still get the overnight production report from Claude for Manufacturing, because no connector is required. The core inputs are CSV/XLSX planning, production and maintenance exports in the M365 export folder. A connected ERP, either NetSuite or Infor M3, adds standard cost and open work orders. For maintenance work orders in progress, a connector to the maintenance system (CMMS) is used, with the maintenance export as the alternative. The skill reading these inputs is `morning-plant-pulse`.